"Signed in to the organization" is the line the terminal prints after `claude auth login` when a developer has signed in from Claude Code to an organization managed in the Enterprise Admin Console. A different line, "Login successful.", means the developer picked another account in the browser. In that case the developer runs `claude auth login` again and selects the organization.